Can a self-hosted Claude Managed Agents server reach its SMTP server by IP address instead of by name? It can, provided that the SMTP server's certificate matches that address. If the certificate matches only `smtp.example.com`, that hostname is the value to use. Neither form may end in a port suffix such as `:587`. The hostname or IP address goes in `mail.host`, which has the environment variable `CMA_MAIL__HOST`.